# Questions and answers: who is behind an activity in the Claude Compliance API?

These answers concern activity types accepted by the `activity_types[]` filter of `GET /v1/compliance/activities`.

**Which LTI events come from Anthropic?**
`lti_platform_created` and `lti_platform_updated` record Anthropic staff creating or updating an LTI platform integration for an organization. Launches are separate, reported as `lti_launch_initiated` and `lti_launch_success`.

**Does `group_updated` always mean an admin edited the group?**
No. It can come from an RBAC (role-based access control) admin or from SCIM provisioning. Other group types include `group_viewed`, `group_member_removed`, `group_visibility_updated` for the visibility policy, and the bulk revocations `group_project_shares_revoked` and `group_skill_shares_revoked`, each covering a group's shares in one organization.

**Who maintains trusted guests for meetings?**
Members keep their own lists, and their edits appear as `meeting_trusted_guest_added` and `meeting_trusted_guest_removed`. Telling the Claude Meetings assistant whether to treat an external guest as a colleague in a meeting is instead `meeting_assistant_updated`, which also covers the assistant joining, not joining or leaving, and requests to pause or resume.

**Who submits a ban appeal?**
A member does. `org_ban_appeal_submitted` means a member asked Anthropic to review a ban on the organization.

**What other organization-wide changes have a type?**
`org_capability_grant_added` and `org_capability_grant_removed` track capability grants on workspaces, roles and cloud accounts linked in the Verification Portal. `org_analytics_api_capability_updated` marks the `analytics_api` capability being enabled or disabled. `org_bulk_delete_initiated` marks the start of a bulk deletion, `invoice_collection_method_updated` a changed invoice collection method, and `managed_organization_setup_completed` the finished setup of a managed (AWS Marketplace) organization.